**Cache hits vanished in a Claude conversation with thinking**

*Prompt caching worked fine on our Claude API chats until last week's refactor. We now change thinking settings per message and also clear old reasoning. Which one broke it?*

Either change can, and both may be at work. The prompt cache, which bills earlier turns at the cache read rate, keeps matching only while the thinking settings stay the same, so varying them from message to message loses hits. Thinking block clearing, which removes thinking blocks from earlier turns, has its own effect: the cache misses from the first cleared block onward. Hold the thinking settings steady across the conversation, and weigh what clearing saves against the misses that it causes.